A platform administrator, Renée, wants her team's parallel working copies kept outside the repository folder. So far she has asked people to create each directory by hand before starting Claude Code, and they often forget.

Claude Code has a hook for this. By default, `claude --worktree <name>` runs `git worktree` logic and puts the new worktree, a separate working directory with its own files, under `.claude/worktrees/`. A `WorktreeCreate` hook, configured under `hooks` in `settings.json`, replaces that default logic entirely, including the choice of location. The hook command reads the worktree name from the JSON on stdin, creates the directory wherever Renée wants it, and prints the path so Claude Code can use it as the session's working directory.

One consequence needs attention: with the hook in place, `.worktreeinclude` is not processed for `--worktree`. Her script must copy local files such as `.env` itself.